Configure Memory, a plugin in the Claude marketplace that connects Claude to a user's Configure profile (a memory shared across AI assistants), provides five tools:

- `configure_profile_read`
- `configure_profile_search`
- `configure_profile_remember`
- `configure_profile_remember_many`
- `configure_profile_forget`

Every name begins with `configure_profile_`. The plugin's listing says Claude can show the profile, search it, save one or a few items to it, and delete a memory it saved.